`/auth/claude` is the sample value of the `href` on the Claude sign-in button in Claude Platform OAuth (beta). It stands for a route on the developer's own back end, the one that starts the sign-in with Claude. An application sets the attribute to wherever its own sign-in route lives.

```html
<a class="claude-button" href="/auth/claude">
  <!-- inline Claude logo SVG omitted here -->
  Sign in with Claude
</a>
```

Endpoints and parameters of the beta can change.